**Q: I assumed that files I upload for a Managed Agents session disappear along with the session. Is there anything for me to clean up?**

There is one thing: the original upload. Mounting a file into a Claude Managed Agents session involves two files with different IDs and different lifetimes.

The session-scoped copy, which session creation makes from your upload, is garbage-collected with the session. You don't need to remove it.

The original, which you created in the TypeScript SDK with `const uploaded = await client.beta.files.upload({ file })`, stays until you delete it with `files.delete(uploaded.id)`. Use the ID from the upload response for this. The value in `session.resources[0].file_id` refers to the copy and does not identify your original.